"Should one agent do everything, or should we split the job?" A chief investment officer puts the question to her technology team, noting that her human staff are divided into market specialists, modelers and risk reviewers.

Anthropic's financial services guide to building autonomous AI agents speaks to the second option. It discusses Model Context Protocol (MCP), an open framework developed by Anthropic that lets agents connect and interact with external tools, applications and data sources. According to the guide, MCP's "true power emerges when orchestrating multiple specialized agents into collaborative intelligence networks." Financial institutions can create agent teams in which each member brings specific expertise. In the guide's private equity example, separate agents handle market analysis, financial modeling and risk assessment, each using different data, and a fourth agent aggregates their insights.